**I resend the last few turns byte for byte after a recap that my backend generates. Nothing in those turns changed, so why would their thinking be rejected?**

Identical kept turns aren't enough. Claude models with preserved thinking, such as Claude Fable 5.1, run a prefix check, which compares each thinking block you send back with the conversation that produced it. Your recap took the place of the messages that thinking came after, so the blocks fail the check.

This holds wherever the prefix check runs, whether or not you use on-demand compaction. The check accepts a swap when the Claude API wrote the summary. To keep that thinking valid, have the API write it through compaction (beta header `compact-2026-09-04`), and meet the conditions for kept turns, such as unchanged `system` and `tools`.